Logs from a used-car valuation agent on the Claude API show an odd pattern: the same vehicle history is fetched twice, and a recall database is queried when the customer asked only about mileage. The developer suspects a bug in the tool code.

The prompt is worth reading first, because instructions that ask for extra diligence have known signatures. In measured evals of Claude apps, "verify twice" produced duplicate lookups and re-deliberation, which raised per-case cost by 48%. "Be maximally thorough" produced tool calls that the task did not need, which raised it by 39%.

The repeated history fetch resembles the first mechanism, and the stray recall query resembles the second. If either phrase is in the prompt, the developer removes one, reruns the eval, and compares tool calls, cost and quality. Those figures came from representative benchmark evals and should be re-measured on this agent.